`computer_toolset_20260801` is the computer use toolset to declare on Claude Fable 5.2. It takes the place of the tool type `computer_20251124`, which Claude Fable 5 accepts when its beta header is sent. On Claude Fable 5.2, a `tools` entry of that older type gets a 400 error on all platforms but one: Amazon Bedrock is the exception. Migrating computer use code from Claude Fable 5 includes swapping that declaration.